**Teaching a framework while editing code for a learner**

A person learning when to use a tool, a skill or a subagent will often ask a coding assistant to make the changes for them. Anthropic's StockPilot workshop (Code with Claude 2026, Workshop W5) wants those changes made and also used for teaching, as the learner breaks apart an inventory agent. This pairing role is assigned to Claude Code, with the wording "treat every edit as a teaching moment," in `agent-decomposition/.claude/CLAUDE.md` of the anthropics/cwc-workshops repository.